An analytics developer at a recipe and meal-planning service stores a "written by" column for every streamed answer. So far he has copied in the model name from his own request. Since he let the Claude API hand refused requests to another model, that copied name is no longer reliable.

With server-side fallback (beta, header `server-side-fallback-2026-07-01`), a refused request is retried on another model inside one call, and the stream itself reports who is writing. Tracking takes two steps in the Python SDK. Take the initial value from the `message_start` event, then overwrite it at each `content_block_start` event that carries a block of type `fallback`. Given a `stream` from `client.beta.messages.create` with `stream=True`:

```python
model = None
for event in stream:
    if event.type == "message_start":
        model = event.message.model
    elif event.type == "content_block_start":
        block = event.content_block
        if block.type == "fallback":
            model = block.to.model
```

When the loop ends, `model` holds the value for his column, unless the stop reason is `refusal`, which means no model answered.